**`client.beta.sessions.events.stream` can end early**

`client.beta.sessions.events.stream` opens a session's event stream in the Python SDK for Claude Managed Agents (beta). The async tools tutorial client reads every event from it in one loop:

```python
with client.beta.sessions.events.stream(session_id) as stream:
    send_message("Deploy main to staging.")
    for event in stream:
        ...
```

`send_message` is the client's helper that posts a `user.message` event. The loop has cases for tool calls, agent messages, idle status and termination, but none for a stream that ends early. An application that adopts this client must handle that failure itself.